**Choosing a client timeout for marketplace validation**

Checking plugin marketplace content through the Plugins API, which Claude Enterprise organizations use, may take as long as 120 seconds on either `validate_archive` or `validate_repository`. A client should therefore be allowed to wait considerably longer than that. If the work is still incomplete when the 120 seconds run out, the validation report says so in its `manifest_error_code` field, where the value is `"marketplace_validate_deadline_exceeded"`.